**I've used FiftyOne for years and want to extend it with my own tooling. Does the Claude marketplace plugin offer anything for developers, or is it all data handling?**

The FiftyOne plugin in the Claude plugin marketplace has a group of development skills alongside its data and model skills. They help scaffold custom FiftyOne plugins with operators and panels, and they help build UIs with the VOODO design system. The development skills also generate Jupyter notebooks and enforce FiftyOne code style conventions. For problems, they troubleshoot common issues such as persistence, connections and performance. One example prompt in the plugin's listing is "Scaffold a new FiftyOne plugin".